An organization with a Legacy Zero Data Retention (ZDR) arrangement can't send batches from a workspace where Anthropic's reviewers have been switched off through the Anthropic Human Review setting. Moving the workspace to Enterprise Frontier Safeguards does not lift the restriction. Two alternatives exist: sending the requests through the Messages API, or submitting the batches from a workspace where Anthropic Human Review is on. Organizations without such a Legacy ZDR arrangement are unaffected, and for them the Batch API works with the review turned off.